**Once I've created a message thread, can I clean up the files my conversation references? I figure the server has its own copy.**

Keep them. A message thread (Messages API beta, header `message-threads-2026-08-12`) stores files by reference, so each file the conversation uses has to remain available for as long as you're using the thread.

Here is what the thread does hold: the conversation that the API passes to the model, the `system` and `tools` values from the create request that started the thread, and a fingerprint of the fixed fields. The API checks later requests against that fingerprint, and a differing fixed field produces a 400 error with `thread_fingerprint_mismatch`. Schedule file cleanup for after your last turn on the thread.